The migration guide and the prompting guide are the two model-specific guides that Anthropic provides for Claude Fable 5.2 (`claude-fable-5-2`). The first, the Claude Fable 5.2 migration guide, covers what changes for an application moving from Claude Fable 5.1 or from a Claude Opus model. The second, Prompting Claude Fable 5.2, covers behavioral differences and prompting patterns that are specific to this model.